# Worked example: a long code task with Claude Tag

A team has spent a long thread in `#platform-eng` discussing slow checkout. Priya decides to bring in Claude Tag, which is Claude working in Slack.

**Tagging in.** A session reads its own thread and its channel, but a mention made partway through an existing thread hands Claude only a window of that thread's messages, with other bots' replies left out. Priya repeats the points that matter:

```
@Claude investigate the checkout latency. Key points from above: it began after the last deploy, and we ruled out the database. Push a branch and post draft findings as you go.
```

**Why she asked for pushes.** Claude runs commands and keeps working files in a sandbox, and that sandbox is released a few minutes after the session finishes its turn. A pushed branch or posted draft is already saved somewhere durable while the task is still running.

**The next morning.** Priya replies in the thread, and the same session resumes in a fresh sandbox. It will keep doing so for as long as people use the thread. The conversation and its context are still there, since the session is still kept. Channel memory also survived, and the branch sits in the external system where Claude pushed it. A scratch file that existed only in yesterday's sandbox is gone, so she asks for it and Claude recreates it.

**Checking memory.** Afterward a colleague wants to see what Claude holds for the channel:

```
@Claude what do you remember about this channel?
```

One entry is out of date. He corrects it himself, because anyone in the channel can correct or remove entries.